Substrate Claim Status, a Claude marketplace plugin for checking healthcare claim status without leaving Claude, provides two tools. Its listing names them as follows:

```
claim_status
claim_status_get
```

Both names begin with `claim_status`, and the second adds the suffix `_get`. Use of the plugin and its tools requires a Substrate account.